Memory in Claude Desktop on third-party (3P), the Markdown notes that Claude keeps about a user, follows instructions that depend on the app version. In 20.10192.0 or later, Claude is instructed to save what the user said, not its own conclusions, and to save private details such as health conditions, pay, or ID numbers only when the user asks it to remember them. In 20.12914.0 or later, it is also instructed to update a private detail already on file when the user says it has changed. These are instructions to Claude, and Claude Desktop doesn't check the files against them.